"Leave out thinking" is the practice, under preserved thinking on the Claude API, of replaying a conversation without some of its `thinking` blocks. Three patterns are permitted: omitting blocks from the start of the history with the oldest going first, omitting them from the end, and omitting every one. In each case the surviving blocks have to be an unbroken run of the original sequence. One turn deserves special care: an assistant turn with a `tool_use` block still waiting for its `tool_result` should retain its thinking.